Eight named integrity failures can be recorded against a row in the claude-for-manufacturing plugin's consolidated dataset. Two concern NCRs (`ncr_part_differs`, `ncr_dated_before_wo`), two concern signs (`sign_convention`, `mixed_sign`), and the rest are `end_before_start`, `duration_mismatch`, `future_timestamp` and `units_conflict`. The checks behind them are set out in `join-keys.md`, a reference file of `data-consolidate`. A row with no failures gets null, and a row with failures has them listed in the `integrity_flags` column.